**Is there a legal benchmark number for a Claude model? I remember seeing something around 90% from Harvey.**

You remember correctly. Harvey said that Claude Opus 4.7 scored 90.9% on BigLaw Bench, which is Harvey's own benchmark, and described that result as the highest of any Claude model. The figure comes from Harvey's statement on Anthropic's Claude for legal teams page, where the company said it was excited to deepen its partnership with Anthropic. In the same statement, Harvey said that the Harvey for Claude Connector brings its legal intelligence directly into Claude.